**Where on disk is the CA certificate for a Docker Compose MCP tunnel (Claude Enterprise, 3.0.0 or later)? We never provided a server certificate, and I need its fingerprint.**

Look for `data/ca.crt` inside the install's deployment directory. From that directory, on the first host if you added hosts, run:

```bash
sudo cat data/ca.crt | openssl x509 -noout -fingerprint -sha256 | cut -d= -f2 | tr -d : | tr A-F a-f
```

You get 64 hexadecimal characters identifying the certificate authority (CA), which you match against **Certificates** on the tunnel's page. Two cases call for something else. An install with your own server certificate needs the fingerprint of the `ca.crt` that belongs to the CA that signed its deployed `tls.crt`. A release before 3.0.0 needs the fingerprint from your Anthropic account team.